**The connection check prompt in Claude Tag**

This Claude Tag prompt checks which connections a Slack channel has:

```text
@Claude what can you access from this channel?
```

A user posts it in the channel to confirm that a needed connection is present. For deal and account questions, the one to look for is a Go-to-market connection such as Salesforce, HubSpot or Gong. An admin can add a connection that the channel is missing.